Hired as the first IT administrator at a logistics startup, Kwame has to give Claude in Slack one set of tools for the whole company and an extra set for the data team's channel alone.

Claude Tag, on Team and Enterprise plans, packages access into access bundles. A bundle is a named set of connections (Claude Tag's own sign-ins to tools), repository grants, domains, plugins, and instructions. Each bundle attaches to a scope, and there are three: the Slack page, which is the organization-wide root that every channel gets; a workspace, which covers everything Claude Tag does in that paired workspace; and a single channel.

The company-wide bundle belongs on the Slack page, and the data team's bundle on its channel. Owners manage bundles. On Enterprise, a member with the `Claude Tag Admin` permission can too, and a channel manager can create one for their assigned channel.